**We're turning on async tools. Can our webhook-only worker stay as it is, waking up whenever the session goes idle?**

Not for answering tool calls. When a Claude Managed Agents session (beta) uses async tools, a tool call can sit waiting for your answer while the session's status remains `running`. The `session.status_idled` webhook, which signals that the agent is awaiting input, might not fire for that call, so a worker that depends on it could miss the request. Listen on the session's SSE event stream and answer tool calls there as they arrive. Webhooks remain useful for other major state changes, such as `session.status_terminated`.